**Our Claude Code GitHub Action runs through a cloud provider. Anything extra to clean up when removing it?**

Yes, there are two additions to the usual uninstall of workflow files and secrets. If the Claude Code GitHub Action was configured with a cloud provider, delete the provider secrets too. Depending on your setup, these include secrets such as `AWS_ROLE_TO_ASSUME`, the ones matching `GCP_*`, or the ones matching `AZURE_*`. Then uninstall the custom GitHub App, and remove the two secrets that belong to it, `APP_ID` and `APP_PRIVATE_KEY`. Remember to delete the workflows that use `anthropics/claude-code-action` from `.github/workflows/` as well, since removing those stops the action from running.